**Q: Did SEP-2085 break or replace any existing MCP governance rules?**

It did not. SEP-2085, created on 2025-12-05 under the title "Governance Succession and Amendment Procedures," was purely additive: it introduced new procedures for the Model Context Protocol project and left the existing governance structures unmodified. For that reason it reported no backward compatibility concerns. The additions filled two gaps, namely what happens when a Lead Maintainer leaves the role, and how the governance document itself can be amended. Keep in mind that this Final SEP is a historical record of the accepted design and doesn't track anything changed after finalization.